The `max_tokens` field of a batch request (`maxTokens` in Java and PHP, `MaxTokens` in C# and Go) has a ceiling of 128,000 on Claude Opus 5.6. Any higher value makes the request return an error. Adding the `output-300k-2026-03-24` beta header doesn't lift the ceiling on Claude Opus 5.6, so a batch request that carries the header and asks for 150,000 tokens still fails. Keep the value at 128,000 or lower.